**The `subscriptions=False` argument of `MCPServer`**

`subscriptions=False` is an argument to the `MCPServer` constructor in the Python SDK for the Model Context Protocol (MCP), version 2.4.0 or higher. It keeps the server from claiming to send list-change notifications. The setting suits a server that never sends such notifications, like the example weather server with its `get_alerts` and `get_forecast` tools.

```python
from mcp.server import MCPServer

mcp = MCPServer("weather", version="1.0.0", subscriptions=False)
```